At nine in the morning, the server that records attendance for a yoga studio's online classes went down just as Zoom sent word that a session had ended. Dana, who owns the studio, wonders whether that notification is lost or will come again.

According to the webhook server example in the Zoom plugin (anthropics/knowledge-work-plugins), Zoom automatically retries a failed webhook 3 times with exponential backoff, meaning that each wait is longer than the one before:

1. The first retry comes 5 minutes after the initial failure.
2. The second retry comes 20 minutes after the first retry.
3. The third retry comes 60 minutes after the second retry.

Each delay counts from the previous attempt. For Dana's 9:00 failure, that puts the retries at 9:05, 9:25 and 10:25, so a server restored before the third retry can still receive the event.